Fatima is a build engineer documenting a Windows classroom app that embeds Zoom meetings. The app's folder holds library files with cryptic names, and she wants to label what each group is for.

The partner-built Zoom plugin in anthropics/knowledge-work-plugins lists the relevant DLLs of the Zoom Meeting SDK for Windows in its notes on Custom UI mode, where the SDK renders video into an app's own window. It sorts them into three groups:

- `zVideoUI.dll`, `zVideoApp.dll` and `zVideoAppFrame.dll` handle core video rendering.
- `avcodec_zm-59.dll`, `avutil_zm-57.dll` and `swscale_zm-6.dll` are FFmpeg decoders.
- `clDNN64.dll` and `mkldnn.dll` are Intel DNN libraries for AI features such as background blur.

With that list, Fatima files the three names beginning with `zVideo` under rendering and the three containing `_zm-` under decoding. The two Intel DNN files go under AI features.